Every quarter, a support lead named Hannah copies customer chats out of Intercom and pastes them into a document so she can look for repeated complaints. The copying takes most of a day, and she always skips some threads.

Claude can fetch those conversations itself through a connector. Connectors give Claude access to the tools where support and feedback data lives, so it can analyze that data. Hannah opens Settings > Connectors in Claude, finds the Intercom connector and enables it.

After that, she asks in the chat: "Pull all Intercom conversations from the past 90 days and tell me what patterns you're seeing." Feedback kept outside her connected tools, such as survey responses or interview transcripts, she uploads to the chat as files so that Claude can read it together with the Intercom conversations.